One kind of admin token from the `ant` CLI for the Claude API manages an organization yet is unable to call Claude. It comes from the workaround for a rejected admin sign-in. When `ant auth login --profile admin --admin` stops with the message `This organization doesn't allow signing in without an API key`, you run the admin sign-in commands again with one change: `--admin` is removed and `--scope "org:admin"` goes in its place.